`enabledMcpServers` is an opt-in list in `~/.claude.json`, one of the two lists where Claude Code records `/mcp` server toggles for each project. It applies to built-in MCP (Model Context Protocol) servers that default to off, and `computer-use` is an example. A regular server doesn't belong in this list, and Claude Code ignores an entry for one.